Amara's startup makes a host application that copies content from Model Context Protocol (MCP) servers into a sandboxed folder where the model works. She has paused two decisions, how to lay files out on disk and who may delete what, hoping an upcoming standard will settle them.

The MCP Filesystems Working Group will not settle either. Its charter limits standardization to the client and server wire format. Host-side sandbox and local-disk semantics are out of scope, and how a host materializes resources into a filesystem for the model stays a host concern. The folder layout is therefore her team's design choice.

Authorization policy for filesystem operations is also out of scope, with one exception: the group may state where the existing MCP authorization specification applies. Amara can resume both decisions now and follow the group only for what passes between client and server.